**Q: With Omit resource parameter on for our Entra-protected MCP server, is the short scope name enough in the Scope field?**

It isn't. When Claude Desktop omits the `resource` parameter for a managed MCP server, write the Microsoft Entra ID scope in full. Find the Application ID URI under **Expose an API** on the app registration that represents the server's API, then add a slash and the scope name:

```
api://<api-app-id>/<scope-name> offline_access
```

Entra ID treats a scope without that prefix as a Microsoft Graph scope. Because Claude Desktop doesn't check that the scope belongs to the server, your MCP server could then receive a token for Microsoft Graph.